The claim-extraction prompt of the Clinical Trial Forecast skill (anthropics/life-sciences) defines confidential material by where it comes from. Anything that comes only from the person's request in `question.md`, or from the background they supplied in `intake/`, counts. The prompt's examples are "a bar, a threshold, a definition of success or any other figure the request set." Such material must stay out of `public_claim` and `public_context`, the standalone restatements written for checkers who use public sources.